When a Claude Code cloud session is queued in a self-hosted environment and no runner is available for it, Anthropic produces a spawn request. A team that prefers not to keep a fixed fleet running can answer each request by launching a Kubernetes Job, an EC2 instance or a Nomad dispatch, so that each session gets its own runner. The launch code goes in a `spawn-runner` hook, which is invoked by the orchestrator, a stateless subcommand that polls for those requests. The arrangement is called on-demand runners. Self-hosted environments are available in public beta to Team and Enterprise plans.